**Decision guide: five choices during commercial-legal setup**

The cold-start-interview skill in Anthropic's commercial-legal plugin (claude-for-legal repository) writes a team practice profile, the file that records how a contracts team works. These are decisions a user may face along the way.

**You see a project-scope warning. Continue or reinstall?** The skill has Claude give this warning once, ahead of the orientation, when the working directory is inside a project. Project scope limits reading to the current directory. If your agreements are in Downloads, Documents or Dropbox, pause and reinstall user-scoped as described in QUICKSTART.md, or continue and move the files into the folder. No warning appears when you work from your home directory.

**You expect setup to know you already. Should you supply details anyway?** Yes. The interview's inputs are your typed answers and the documents you explicitly share. Claude is instructed not to draw on personal Claude history, unrelated conversations, your home-directory CLAUDE.md, prior sessions or user memory.

**You mentioned something relevant earlier in the same conversation. Will it be used?** Claude is to ask first. Personal details join the team profile only if you type or approve them.

**A detail has changed. Is it shared or plugin-specific?** The company profile shared by the legal plugins covers practice setting, company name, industry, what you sell, size, jurisdictions, regulators, risk appetite and escalation names. Playbook positions, review framework, house style and supervision model are kept per plugin.

**Your playbook has moved on. Can you redo setup?** Say so explicitly, for example "my playbook changed" or "let's redo the interview." The skill tells Claude to run the interview again and show a diff before overwriting.